Six aspects of code quality each get their own agent in one Claude marketplace plugin: whether comments are accurate, how well tests cover the code, how errors are handled, how types are designed, whether code guidelines are followed, and where code could be simplified. Assigning one specialized agent per aspect is how the PR Review Toolkit plugin organizes a pull request review.